**What's the call for editing an existing Managed Agents session on Amazon Bedrock, and what can I send in it?**

Use the Update Session endpoint: `POST /anthropic/v1/sessions/{session_id}`. The `session_id` path parameter is the unique identifier of the Claude Managed Agents session you want to change. The JSON body takes four parameters, all optional: `agent` for agent configuration updates, `budget` for the session's enforced spend ceiling, `metadata` for changes to the session's string key-value metadata, and `title` for the human-readable session title. A successful call returns a `BetaManagedAgentsBedrockSession` object, which represents the Managed Agents session on Amazon Bedrock. This is a beta API, and a request can include the header `anthropic-beta: managed-agents-2026-04-01`.